"Delete," in the three-dot menu of Artifacts, deletes a Home Screen widget that Claude made for iPhone or iPad. Open the widget in Artifacts, tap "···," and tap "Delete." An alert may name a scheduled task. If it does, that task and its past runs are deleted along with the widget, and chats from those runs can be deleted too. Claude-made widgets are in beta on the Pro, Max, and Ultra plans.